**Q: Skills and custom slash commands in Claude Code can run shell inline. Any switch to turn that off?**

Yes, the setting is `disableSkillShellExecution`. Claude Code 2.1.91, released April 2, 2026, added it to disable inline shell execution.

Although the name mentions only skills, the setting covered three places:

- skills
- custom slash commands
- plugin commands

That breadth matters before you enable it. A custom slash command or plugin command that relies on inline shell execution is affected along with your skills, so check what your team uses first. The setting arrived in 2.1.91, and `claude --version` shows whether your installed version is recent enough to have it.